# Four mistaken beliefs about Claude Managed Agents

Claude Managed Agents, a beta feature, runs agents in sessions that exchange typed events with your application. Each belief below is followed by what actually holds.

**"A transcript disappears once the work is done."** Sessions are stateful resources, and a transcript persists until you delete it. Managed Agents is not eligible for zero data retention (ZDR). The single exception is self-hosted Managed Agents under Legacy ZDR.

**"Webhooks reuse the stream's event names."** They are listed separately, and some names differ. A webhook reports `session.status_idled` where the session stream reports `session.status_idle`. A related assumption, that every event name fits `{domain}.{action}`, holds for persisted events such as `user.message` but not for the stream-only event deltas.

**"Interrupting cancels everything."** Sending `user.interrupt` stops the agent while it runs. It does not end any workflow run. Two other user events give the agent input: `user.message` delivers text, image, or document content, and `user.define_outcome` sets an outcome for the agent to work toward.

**"Adding up `session.usage` events gives the total."** Each `session.usage` event is already a snapshot of the session's cumulative usage and tracked list cost. Summing several snapshots counts the same usage more than once, so the most recent one is the figure to show. The event carries the session's usage totals, and it carries the budget when the session has one. A budget's amount is in cents, so "500" means $5.